A Numbers Game account with its Ramp integration turned on, plus a Ramp business connected to a company: an accounting firm needs both before it can ask Claude about a client's Ramp bills, card transactions or spend totals through this plugin. These are the requirements given on the Claude marketplace for NumbersGame Ramp, also written Numbers Game – Ramp.